# How to clear three Windows setup problems in Claude Code

Work through these steps in order when setting up the Claude Code CLI on Windows.

**1. Install from a 64-bit PowerShell window.** The Start menu has two entries, `Windows PowerShell` and `Windows PowerShell (x86)`. The x86 one is a 32-bit process, so it triggers "Claude Code does not support 32-bit Windows" even when the machine is 64-bit. If that message appears, run this without switching windows:

```powershell
[Environment]::Is64BitOperatingSystem
```

When the answer is `True`, close the window, open the entry without the x86 suffix, and repeat the install command. An answer of `False` means that Windows itself is a 32-bit edition, and Claude Code needs a 64-bit operating system.

**2. Provide a shell.** Claude Code doesn't require Git for Windows, because it uses its PowerShell tool when Git Bash is absent. The error "Claude Code on Windows requires either Git for Windows (for bash) or PowerShell" therefore means that it found neither one. Install one of them:

- PowerShell 7 from https://aka.ms/powershell, which supplies `pwsh`.
- Git for Windows from git-scm.com/downloads/win. Choose "Add to PATH" in the setup and restart your terminal afterward. This option enables the Bash tool, which helps with Bash-based scripts and tooling.

**3. Check what `claude` opens.** If typing `claude` launches the Claude Desktop app, an older Desktop version may have registered a `Claude.exe` in the `WindowsApps` directory, where it outranks the CLI on PATH. Update Claude Desktop to its latest version.